**Worked example: building two pickers for a QuickDesign segment**

Claude is using the QuickDesign skill (anthropics/claude-plugins-community) on a UGC video. The brief gave no resolution, and segment 2 uses a banana edit, an edited reference image that must be approved before Seedance 2.0 R2V (reference-to-video) runs. Both decisions can be posed through the `AskUserQuestion` picker tool.

Each question needs a header no longer than 12 characters, a single clear question, and between two and four options, each with a `description` of the tradeoff. Both are picker gates, so they take `multiSelect: false`. Neither lists "Other", which the UI supplies.

The resolution question is asked when the brief is silent and the cost multiplier is at least 2x:

```
question: "Render at which resolution?"
header:   "Resolution"
options:
  1. label: "1080p (Recommended)"
     description: "Standard for UGC reels. ~480cr/12s segment."
  2. label: "720p"
     description: "Cheaper, ~360cr. Quality loss visible on large screens but fine for social-only."
  3. label: "Auto"
     description: "Let Seedance pick based on the reference image's aspect. Usually 1080p."
```

After generating the edit, Claude shows it with its file path, public URL or both, because the user opens the file natively and never sees the agent's inline render. The approval question follows:

```
question: "Use this banana edit as the Seg 2 reference?"
header:   "Approve"
options:
  1. label: "Looks good — proceed (Recommended)"
     description: "Run Seedance R2V with this edit. ~480cr."
  2. label: "Regenerate with tweaks"
     description: "Tell me what to change in the prompt and I'll re-edit. ~12cr per retry."
  3. label: "Cancel this segment"
     description: "Skip the edit and reuse the original source reference instead. 0 extra cost."
```

Here "cr" stands for credits. A retry costs about 12 against about 480 for the video run, and the third option drops the edit in favor of the original reference.